**Q: Which in-meeting events does the Zoom plugin's browser example actually listen for? I want to know whether chat and mute state are covered.**

Both are covered. The Pattern 3 example (REST API + Meeting SDK events) of the Zoom plugin in anthropics/knowledge-work-plugins registers seven Zoom Meeting SDK events through `ZoomMtg.inMeetingServiceListener()`:

- `onUserJoin` fires when a user joins.
- `onUserLeave` fires when a user leaves.
- `onActiveSpeaker` reports the active speaker.
- `onMeetingStatus` reports meeting status changes.
- `onReceiveChatMsg` delivers chat messages.
- `onRecordingChange` reports recording status.
- `onUserUpdate` reports audio/video state changes such as muted or video off.

Each registration takes the event name and a callback:

```javascript
ZoomMtg.inMeetingServiceListener('onReceiveChatMsg', (data) => {
  console.log('💬 Chat message:', data);
});
```